**Why not just loosen the existing rule when another namespace asks for Claude?**

Editing a working pattern until it also fits a newcomer looks like the quickest way to give a second Kubernetes namespace Claude API access, but it runs against the guidance for Workload Identity Federation. Suppose `chat` is already federated and `eval` now needs access. The `chat` configuration stays as it is. For `eval`, the operator creates a new Anthropic service account and a new federation rule that targets it, then puts the new `fdrl_...` ID into `ANTHROPIC_FEDERATION_RULE_ID` for pods in `eval`. The practice is a separate rule for each namespace.